**Q: Claude Tag settings can be inherited, and I keep losing track of which level a value came from. Does the Terraform resource for a Slack workspace show that anywhere?**

It does, in the read-only `sources` attribute of `anthropic_beta_claude_tag_slack_workspace` in the Anthropic Terraform provider. For each setting, `sources` reports the settings level that the value in `settings` comes from. It has one nested attribute for each of the six settings: `enabled`, `environment_id`, `guest_policy`, `instructions`, `model` and `reply_mode`.

Five of these report a single settings level. The exception is `sources.instructions`, which is a list, because it names every settings level that contributes text to the instructions.